`sandbox.autoAllowBashIfSandboxed` is a Boolean Claude Code setting that any settings file can hold. With `true`, Claude Code runs most sandboxed Bash commands without a permission prompt, a behavior called auto-allow mode. The approval covers only commands inside the sandbox: a command that can't run there still goes through the regular permission flow. The `CLAUDE_CODE_SUBPROCESS_ENV_SCRUB` variable turns auto-allow off.

```json
{
  "sandbox": {
    "enabled": true,
    "autoAllowBashIfSandboxed": true
  }
}
```